`fallback-credit-2026-07-01` is one of four Claude API betas that enable fallback credit, a beta feature in which a refusal returns a token that a retry on a fallback model redeems. The others are `fallback-credit-2026-06-01`, `server-side-fallback-2026-07-01` and `server-side-fallback-2026-06-01`. Send one on the request that might be refused and one on the retry. The two can differ. All four provide the token fields on a refusal, but `fallback-credit-2026-07-01` alone supports the object form of the token and the outcome object, `usage.fallback_credit`.